**Deterministic guardrails and audit trails for an agent**

Some checks need to happen deterministically while an agent is otherwise left free to pursue its task: blocking a dangerous operation, validating an action, or keeping an audit trail. The Claude Agent SDK covers this need with scripts that run automatically on events, including before or after particular tool calls. These scripts are called hooks, and the Claude Cookbook chief of staff example writes them in Python.